**Q: I'm new to self-hosting Claude Managed Agents and started with the `docker/` demo. Each session gets its own container, so are my sessions isolated from one another?**

They aren't. The `docker/` demo is the baseline of the self-hosted sandbox quickstarts in Anthropic's claude-quickstarts repository, and it is built entirely on the `ant` CLI:

```
ant beta:worker poll   # on the host
ant beta:worker run    # in each container
```

It uses one credential everywhere: the environment key, with which the host polls the self-hosted environment's work queue. That same key goes inside the containers. An agent can read its container's environment, so in this variant the containers protect the host, but they do not protect sessions from each other.